# The Extraction Schema in clinical-note-extract

Anthropic's GitHub repository anthropics/healthcare contains a healthcare plugin, and one of its skills, clinical-note-extract, performs structured extraction from clinical notes. The skill begins by defining a schema. In this first step, the user's request is turned into a precise schema object that Step 2, the extraction itself, can execute against. The schema is deliberately small, and most fields need nothing more than a description.

Two parties use the schema. The worker is the subagent that reads a note and returns values. The orchestrator runs a validation pass over those values afterward.

Every variable gets one entry, and an entry has at most three keys. The only required key is `desc`, a single line that says what counts as the variable, phrased in the note's own terms. The worker reads this line.

The second key, `finding`, is optional. It is set to `true` when assertion context matters, as it does for a symptom, a condition or an exposure. The flag directs the worker to classify three things about the mention, `presence`, `temporality` and `experiencer`, following the skill's file `references/assertion-classes.md`.

The third key, `check`, is also optional and has the form `{kind, ...params}`. It tells the orchestrator how to validate the extracted value, and the validation pass dispatches on `kind`. The worker can see `check` but never executes it.

Those three keys are the whole contract. The schema has no `type` enum, because the description already says what to look for. A value comes back as whichever primitive the note stated: a string, a number or null. A complete entry can therefore be as short as this one:

```json
"home_oxygen": { "desc": "is the patient on home O2", "finding": true }
```